Explicit cache breakpoints are the way to use prompt caching with Claude on Amazon Bedrock's `bedrock-runtime` endpoint, which serves the `InvokeModel` and `Converse` APIs. They take the place of automatic prompt caching, the mode turned on by a `cache_control` field at the top level of a request. That top-level field is not supported on `bedrock-runtime`.